A Slack handoff that dead-letters is the result of leaving one setting empty ahead of the first scheduled run of Anthropic's Renewal Watcher template (anthropics/claude-for-legal). Delivery depends on the orchestrator, which takes the `handoff_request` from the `alert-writer` worker and passes it to a separate Slack send worker, since the agent posts nothing to Slack on its own. The orchestrator finds the channel in the playbook configuration, in the field House style → Renewal alerts.